**In my Python Agent SDK app, sometimes an `Agent` call returns without waiting and sometimes the caller blocks. Claude isn't setting `run_in_background` either time. What decides it?**

It depends on who makes the call. With `run_in_background` omitted from Claude Code's `Agent` tool input, the defaults are:

- **Main agent calling:** the new agent goes to the background, the main agent doesn't wait, and the result carries `status: "async_launched"`.
- **Subagent calling:** that subagent waits for the agent it started. The exception is a new agent whose definition sets `background` to `True`; it runs in the background instead.

Check your version as well. The waiting default for subagents applies from Python SDK v0.2.169; in earlier releases, agents started by subagents ran in the background by default too.